**Q: What problem with traditional customer support does Intercom say it is trying to solve?**

Cost is the core of it, according to Fergal Reid, VP of AI at the customer service software company Intercom. In Anthropic's case study on Intercom and its Claude-powered AI agent Fin, Reid said, "Customer support is very expensive to deliver." He explained that support reps spend a lot of time searching for authoritative answers, even for questions they have seen before. In his view, businesses are left with three options: accept slower response times, accept lower quality, or hire to scale their team "in an unsustainable fashion."